**Searching proxy logs for my agent listing call. It's a POST, right?**

*I ran `ant beta:agents list` and filtered our outbound logs on POST, since that's what I associate with the Claude API. Nothing matched.*

It's a GET. The `ant` CLI turns `ant beta:agents list` into `GET /v1/agents HTTP/1.1`, addressed to `api.anthropic.com`. The first lines of the debug trace show it:

```bash
ant --debug beta:agents list
```

```text
GET /v1/agents HTTP/1.1
Host: api.anthropic.com
```

Filter your logs on that method and path. If you point the CLI somewhere else with `--base-url`, which overrides the API base URL, run the command with `--debug` and read the request line and `Host` from stderr to see what applies to your setup.